**Q: I've built plenty of REST APIs but this is my first FHIR server. My understanding is that a successful create returns 201 with a Location header and a successful delete returns 204. Does Anthropic's FHIR developer skill agree?**

Yes. The `fhir-developer-skill` in Anthropic's anthropics/healthcare repository gives three success codes for a FHIR API, and yours match two of them. A successful create returns `201 Created`, and the response should include a `Location` header. A successful delete returns `204 No Content`. The third code, `200 OK`, covers the remaining operations: a successful read, a successful update and a successful search. In the skill's FastAPI example, the create route is declared with the 201 code:

```python
@app.post("/Observation", status_code=201)
```